The Deal Desk starter app, at `production-ready-agent/starter` in Anthropic's cwc-workshops GitHub repository, is the Next.js app that participants build during a Claude Managed Agents workshop. It presents a chat-first interface over a multi-agent M&A research team. The UI, the event reducer, the agent definitions and the provisioning scripts arrive finished. The route handlers in `app/api/` do not: they are stubbed with seven TODOs, which participants fill in one at a time. The app starts with these commands:

```bash
bun install && bun dev
# open http://localhost:3000
```